People who want to manage Bing Webmaster Tools and get reports from it while working in Claude can find a plugin for both jobs in the Claude marketplace. It works through Markifact, and its listing says that every change waits for the user's approval. The plugin is named Bing Webmaster Tools by Markifact and is listed at claude.com/marketplace/plugins/bing-webmaster-tools-by-markifact.